**Seeing which memories a store holds on Amazon Bedrock**

When the goal is to see the memories in one memory store, the request is a GET to the same path that is used for creating a memory. Only the HTTP method separates the two calls:

```
GET  /anthropic/v1/memory_stores/{memory_store_id}/memories
POST /anthropic/v1/memory_stores/{memory_store_id}/memories
```

In the Memories (Amazon Bedrock) beta API, the GET form is named List Memories and the POST form is named Create a Memory.